A company's data team wants one assistant to answer questions about revenue, the sales pipeline, and product usage, without loading all three sets of notes for every question. An Agent Skill handles this through progressive disclosure, in which Claude selectively loads what each task requires. The filesystem-based model of Skills makes that possible. The team lays out its directory this way:

```text
bigquery-skill/
  SKILL.md        (overview, points to reference files)
  reference/
    finance.md    (revenue metrics)
    sales.md      (pipeline data)
    product.md    (usage analytics)
```

When a user asks about revenue, Claude reads `SKILL.md`, finds the pointer to `reference/finance.md`, and calls bash to read only that file. Meanwhile `sales.md` and `product.md` stay on the filesystem and consume zero context tokens until a request needs them.